A university retired its orientation-week iPhone app, and a staff developer has been asked to end its Claude access. She doesn't remember which of the organization's workspaces it was billed to.

She doesn't need to. The app authenticates to the Claude API with App Attest, the keyless method for iOS and macOS apps, so it is registered as an app integration. The Claude Console's App integrations page, `platform.claude.com/keys/app-integrations`, lists integrations from every workspace in the organization. The **Workspace** column shows where each one belongs, and the **Workspace** filter narrows the list to a single workspace.

At the end of the integration's row, she opens the **More actions** menu (three dots), selects **Revoke**, and confirms. It is worth checking the row first, because revocation is permanent and covers every bundle ID in the integration.